A response `id` on a Claude API message thread (beta) is good for one continuation. After you use it as `previous_message_id`, the reply brings a new `id`, and the following turn must use that one. Threads only grow at the end. Editing an earlier message, branching from it, or changing a create-only or fixed field such as `system`, `tools` or `model` takes a new thread: send `"thread": {"type": "create"}` with the full conversation and the new values.